**cloudflared's place in front of the MCP tunnel proxy**

cloudflared is the container through which traffic reaches the proxy in a Docker Compose deployment of MCP tunnels on Claude Platform (research preview). It forwards to `http://localhost:8080`, matching `listen_addr: ":8080"` in the proxy config. The loopback address resolves to the proxy because cloudflared is placed in the network namespace of the `mcp-proxy` service. Two lines of the `cloudflared` service set this up:

```yaml
command: tunnel --no-autoupdate run --url http://localhost:8080
network_mode: "service:mcp-proxy"
```